Inference hooks, the feature that sends governed Claude requests to an organization's AI security server for an allow or deny verdict, are offered only to Claude Enterprise organizations. Setting them up takes the `organization:manage` permission in claude.ai. Just two roles carry that permission: Owner and Primary owner. A member with any other role cannot configure the hooks.